# Questions from developers new to the Claude Agent SDK

**What is the Claude Agent SDK for?**
It lets you embed the autonomous agent loop of Claude Code in your own application. The SDK is a standalone package, and through it your code controls tools, permissions, cost limits, and output.

**Do I have to install Claude Code first?**
Usually not. A native Claude Code binary is bundled with both the TypeScript SDK and the Python SDK, and that covers most installs. Some installs still need Claude Code installed separately.

**Why did one response from Claude produce several `AssistantMessage` objects?**
When Claude evaluates the current state in the loop, it can answer with text, request one or more tool calls, or do both. The SDK yields a separate `AssistantMessage` for each content block. A response made of one text block and two tool call requests reaches your code as three messages.

**How many turns will my prompt take?**
That depends on the task. A turn is one pass through the loop, in which Claude produces output and the SDK runs any tools it requested. Asking "what files are here?" might take two or three turns, with one or two `Glob` calls followed by a reply that lists the results. Asking the agent to "refactor the auth module and update the tests" can lead to dozens of tool calls spread over many turns as Claude adjusts after each result.

**Can I stop or change a tool call that Claude requests?**
Yes. Use hooks, which act before a tool runs and can intercept the call, modify it, or block it.